Before any agent touches a file, a staff engineer at a payments startup wants to know what to prepare for a language port, and in what order.

Step 1 of the six-step migration process that Anthropic published on July 16, 2026 for Claude Code builds three foundations:

- a rulebook, which says how to translate the code;
- a dependency map, which orders the implementation workstreams;
- a gap inventory, which lists places where code must be refactored rather than just translated.

Order matters for two of these. The rulebook must come before the gap inventory, because the inventory is defined by what the rulebook's defaults won't cover. The engineer therefore writes the rulebook first and then catalogs what falls outside it. The two documents are tested together in a joint audit.